**`list_cost` above `max_list_cost` on a paused session**

`list_cost`, the reported spend of a Claude Managed Agents (beta) session at public list rates, can exceed `max_list_cost`, the budget cap, once the session has paused. A cap of `"50"` (50 cents) may be paired with a recorded `"53"`. The request that pushed the total over was admitted while the session was still below the cap, and it ran to completion. This is expected behavior and not a billing error.